**Showing Claude the screen**

To let Claude see the desktop, your application captures the display, encodes the PNG as base64 and returns it in a list of content blocks. That list becomes the `content` of the `tool_result`, in place of a text string. The string `<base64 PNG>` below stands for the encoded image data.

```json
[
  {
    "type": "image",
    "source": {
      "type": "base64",
      "media_type": "image/png",
      "data": "<base64 PNG>"
    }
  }
]
```

This image block is the way to answer the `screenshot` action of the computer use tool, `computer_toolset_20260801`, on the Claude API.